The first decision rule in a measured latency search (many latency changes to a Claude API workload weighed on an eval) pins down two things: the wait being measured and the percentile at which it is read. When the user also watches a second wait that has a limit, that limit is written into the same rule. The second limit is held to the same test that decides whether a result clears the quality bar.